An orchestra's developer lost the response to an upload last week, confirmed that the rehearsal-schedule plugin's version was stored, and moved on. Section leaders now say that its skills are unusable. He never saw `registration_pending`, so he doubts that registration is involved.

It still can be. Registering a version's skills with claude.ai makes them usable by members, and an upload that failed in another way can also leave that step incomplete. No field in the Claude Platform Plugins API shows whether it finished.

He works by elimination, ruling out the version's content scan and the plugin's installation settings first. If both are fine and the plugin is not pinned to a chosen version, he follows the `registration_pending` steps, which begin with uploading the same files again. That stores another identical version, and members can lose the plugin through content scanning.